**I assumed that creating a Claude Console organization was all it took to get going with the Claude API. My org exists now, so I'm done, right?**

Not yet. A new Claude Console organization doesn't let you start using the Claude API by itself, because the account also has to be funded. Funding means buying usage credits, which are prepaid funds added to the organization's balance. To buy them, fill out the additional information about your organization and use case, then enter your payment details and fund the account. With that purchase complete, you can begin using the Claude API.